Moving from an annual Claude Pro plan to the Ultra plan can produce an account credit. If the remaining balance on the annual Pro plan is greater than the Ultra plan price, the user receives a credit for the remaining balance, and it is applied to future subscription costs. To receive the credit, the billing address used to purchase Ultra must be the same as the previous subscription's billing address.